**My understanding is that the Claude SDK Tool Runner always generates tool schemas, so nobody writes the JSON anymore. I'm on PHP. Does that hold for me?**

No. Automatic schema generation in the Tool Runner (beta) covers Python, TypeScript, Java, Go and Ruby. PHP's `BetaRunnableTool` doesn't generate anything: it wraps a run closure around a schema that you write by hand, so you still supply the raw JSON Schema for the tool's inputs.

Hand-written schemas are also needed in two other cases with the Claude API. One is the manual approach to tool use, where you define tools yourself without the runner's generation. The other is any SDK that has no tool runner support. In the raw format, a tool has a `name`, a `description` and an `input_schema`.